Halfway through a long refactor, Noah, a student who moves between several projects, can't recall which Claude model his session is running on. He has been scrolling back through his shell history looking for the command he launched with.

Claude Code shows the current model in two places. The first is the status line, which helps only if Noah has one configured. The second is a command he can type inside the session:

```text
/status
```

Besides the model in use, `/status` displays his account information. Checking matters because a session can run on a model other than the one he expects, for example when Claude Code switches to a fallback model. To change it, he runs `/model`.